**Questions and Answers: The Analytical Sections of the S&P Global Corp Dev Tear Sheet**

The tear-sheet skill in the S&P Global plugin (anthropics/financial-services repository) has a Corporate Development (Corp Dev) template for evaluating acquisition targets. Two of its sections rest on synthesis.

*Which section is the centerpiece, and which is the capstone?*
Strategic Fit Analysis is the centerpiece. Integration Considerations, section 8, is the analytical capstone, and it is required and cannot be cut.

*How does the centerpiece stand out?*
It is set at 9.5pt (size: 19), a little above body text, and uses the indented block-style bullets of the global style config (360 DXA left indent). It takes no left-border accents, which render inconsistently in docx-js.

*What goes into Integration Considerations?*
It holds 3-4 substantive bullets synthesized from the rest of the profile. They address key risks (customer concentration, key-person dependency, technology debt indicators) and synergy signals (shared customers, complementary products, overlapping technology vendors). They also address integration complexity, judged by employee count, number of products and geography, with multi-country operations counted as harder. The remaining theme is the set of open questions to diligence before a bid.

*Are those bullets presented as data?*
No. The template requires a clear label marking them as analytical observations, not facts from the data source.

*What happens when the target is private?*
The profile then leans heavily on its qualitative sections, namely Business Overview, Strategic Fit and Relationships. According to the template, this is expected and the profile remains highly valuable.